**Decision guide: handling missing data on the Equity Research Tear Sheet**

Data coverage differs from company to company. The S&P Global plugin's tear-sheet skill, published in the GitHub repository anthropics/financial-services, tells Claude what to do on its Equity Research Tear Sheet when the data tools return less than a full set.

**Do the tools return forward multiples?** If they do, the multiples must appear in the Valuation Snapshot table. Analysts value companies on forward earnings, so showing only trailing figures when forward data exists counts as a significant gap. If they do not, Claude shows trailing multiples only and adds the note "Fwd estimates N/A."

**Where does peer context come from?** Comps are comparable companies.
- When the user supplied comps, the table gets a column for each, or a "Peer Median" column if there are 3+ comps.
- When the user supplied none but the tools return peer data, the table includes a Peer Median column.
- When neither exists, the company's own multiples stand alone.

**Is segment revenue available?** The skill queries the last 2 fiscal years because year-over-year growth requires both. Without segment data, the Revenue & Segment Breakdown is skipped, never left as a blank table.

**How much consensus data came back?**
- With price target and recommendation data, a compact block of Mean Price Target, # of Estimates and Buy / Hold / Sell goes below the estimates table.
- Without it, the block is omitted instead of showing empty rows. A thinly covered company may show only revenue and EPS estimates.
- With no consensus data at all, Consensus Estimates is skipped and the sheet notes "Consensus estimates not available."

In every case, Claude is told never to fabricate or estimate a consensus figure.